One shared circuit breaker covers all check types in Inference hooks, the Claude Enterprise feature that asks your AI security server for a verdict before Claude processes a request. File checks, which are in beta, have no breaker of their own: their failures are counted together with failed prompt checks and failed tool call checks. When the breaker trips, it does not matter which type of check caused it, because checks of every kind stop.